`ProcessError` and `CLIJSONDecodeError` cover two different failures in the Python Agent SDK. `ProcessError` reports a failed process and exposes its exit code as `e.exit_code`. `CLIJSONDecodeError` signals that the response could not be parsed. Both come from `claude_agent_sdk`. If the same `try` block also handles `ResultError`, that clause goes above `ProcessError`, its parent class.

```python
from claude_agent_sdk import query, ProcessError, CLIJSONDecodeError


async def main():
    try:
        async for message in query(prompt="Hello"):
            print(message)
    except ProcessError as e:
        print(f"Process failed with exit code: {e.exit_code}")
    except CLIJSONDecodeError as e:
        print(f"Failed to parse response: {e}")
```